**Claude Meetings (beta) and Meetings with external guests**

"Claude Meetings (beta)" is a capability in Claude Enterprise custom roles that lets organization members with the role add Claude to their meetings, where it can be used to take notes, create artifacts, and delegate tasks. "Meetings with external guests" is listed as its own capability. It lets members with the role add Claude to meetings that include external guests. Both are set per custom role and apply to members whose role is "Custom."